**When someone picks Continue with Claude for our connector, can we show our branding first, or must we bounce them on immediately?**

Both approaches are allowed in the signing in with Claude beta. When Claude's request reaches your authorization server with `idp_hint=claude`, the parameter that marks the person's choice of **Continue with Claude**, you can send them directly to Claude's approval page. Alternatively, display an optional Continue with Claude page on your own site, holding a single button labeled with one of the allowed phrases.

If you build that page, put your product's name on it. The visitor may have come from a plugin, meaning a bundle of connectors and tools, that somebody else published.